**Q: When the Claude API sends back an error response, what does the Ruby SDK give me to inspect?**

You get an `APIStatusError`, which in the Anthropic Ruby SDK means that the service answered with an error. It carries `url`, `status`, `headers`, `body` and `type`, the last being parsed from the body's `error.type`. A factory method, `APIStatusError.for`, picks the concrete subclass by status. The choices are `BadRequestError`, `AuthenticationError`, `PermissionDeniedError`, `NotFoundError`, `ConflictError`, `UnprocessableEntityError`, `RateLimitError` and `InternalServerError`. A status that matches none of those produces a plain `APIStatusError`. All of them belong to the `Anthropic::Errors::Error` family.